`/code-review`, the Claude Code command for reviewing code, was changed in version 2.1.218 (July 22, 2026) to run as a background subagent. Because the review ran in a separate agent in the background, its work no longer filled the user's conversation. The command also kept stacked slash commands as its review target.